**Q: How does the ip-legal cease-desist skill know who has to sign off on a letter before it goes out?**

It reads that from your practice profile, the configuration file that the IP Counsel plugin in Anthropic's claude-for-legal repository relies on. The skill tells Claude to look under `## Enforcement posture → Approval matrix`, take the approver listed in the row for cease-and-desist (C&D) letters, and also pull any automatic escalations. Both must be surfaced clearly in the pre-delivery gate, the checkpoint that runs in send mode before a final draft is written to disk. The skill's wording is "Surface both in the gate; do not smother them."